The OAuth app and the Claude Console organization are the two sources of stopped or canceled connector review requests in sign-up from your connector, the beta feature that offers **Continue with Claude** to people who add your connector. On the app's side, a change that started a review cancels an open request, which you make again after the app's review ends. On the organization's side, a data setting such as zero data retention, HIPAA readiness or a customer-managed encryption key prevents submission in the Console, so you contact Anthropic support.